# Worked example: one project's activity in a Claude Desktop on 3P collector

An organization runs Claude Desktop 20.24353.0 on third-party (3P), exports to its OpenTelemetry collector, and sets the content capture key `otlpContentCapture` to `["userPrompts"]`. Maya works in one project for an afternoon.

**She chats in the project.** The logs and metrics arrive under the `service.name` `cowork`, which covers chats and tasks. Her message text is captured, along with the name of the project that she created. Claude's responses are captured by default too, although `assistantResponses` isn't listed, including messages sent mid-task. Her prompts from the Claude tab can carry her time zone and local time unless the **Location metadata** switch is off. The category also covers conversation titles.

**Claude saves to the project's memory from the project's chat.** On 20.24353.0 or later, that call reaches the collector without its text. If the organization didn't capture model responses, results of Claude's tools that read other chats and sessions would also arrive without text. Either text can still show up in other events.

**She opens a Code session in the project's folder on her computer.** These records use `claude-code-desktop`, unless `otlpResourceAttributes` sets another `service.name`. The application's own events go to `claude-desktop`. A signed-in terminal would report as `claude-code`, or a name that the administrator sets, if Claude Code in the terminal is managed from the Enterprise Admin Console.

**The administrator totals the cost.** On 20.12914.0 or later, chats and tasks in a project and Code sessions in its local folder carry `claude.project.id`. Summing `claude_code.cost.usage` by that attribute puts Maya's chat and Code session under one project.